A team choosing where to run an agent that delegates to other agents should check which `multiagent` type it needs. With `coordinator` and no advisor model, Amazon Bedrock is an option. With `multiagent_20261001` or an advisor, Bedrock is ruled out, which leaves the Claude API, Claude Platform on AWS and Claude Models on Google Cloud (Anthropic managed). The capability in question is multiagent orchestration in Claude Managed Agents. Its status is beta for every model, and requests need the beta header `managed-agents-2026-04-01`.